"Symmetry → WLOG" is an entry in `solver_heuristics.md`, the heuristics file that Anthropic's math-olympiad plugin provides for solver subagents. WLOG stands for "without loss of generality". The entry says that when a problem is symmetric in x, y and z, the solver may assume the ordering x≤y≤z. It attaches one condition to this assumption: the conclusion must also be symmetric.